The self-rendered approach in the Zoom Meeting SDK for Windows gives the application raw video to draw on its own. The SDK decodes video internally, then delivers a raw YUV420 frame for each participant through a delegate callback:

```
IZoomSDKRendererDelegate::onRawDataFrameReceived(YUVRawDataI420*)
```

The pixel data arrives as Y, U and V planes, and frame metadata gives width, height and rotation. The app then renders the frames with an engine of its choice, such as D3D11, OpenGL, Vulkan or GDI. The Zoom plugin's Meeting SDK (Windows) skill describes this path as offering maximum control.